Anthropic's guide "Building Effective AI Agents" describes, in its chapter on common architecture patterns, when a single-agent system is a good fit. A single-agent system is one AI-powered agent running in a continuous loop of perceiving its environment, deciding next steps and acting toward a goal. The guide says such agents excel at open-ended problems where the path forward isn't clear from the start. Its reasoning is that the solution can't be predetermined, because nobody knows how many steps will be required or what obstacles will emerge along the way.